Two client firms have merged, and Dmitri, an account coordinator at a freight broker, has to tidy up afterwards. He needs to see every person and every deal attached to the old company, update dozens of entries, add a new contact, and remove a duplicate.

Dmitri's team uses Zoho CRM, and the Zoho CRM connector for Claude covers this under record management. Its marketplace listing says Claude can create, read, update, and delete records in any module. It can run bulk operations, so dozens of changes need not be made one at a time. It can also work with related records, such as the contacts and deals under an account. Dmitri could ask Claude to list the contacts and deals under the old account, update them in bulk, create the new contact, and delete the duplicate.